**The client disconnected, but the server may have kept going**

Your side of a streamed turn can fail at a moment when the server is mid-generation or has finished and saved the response. Either state explains why the Claude API may turn down a second copy of the same continue request on a message thread (beta header `message-threads-2026-08-12`), a conversation held briefly on the server. You don't need to work out which state applied. Resending your exact history in a fresh create request is safe, and that step is called a replay.